Ben, an open-source maintainer, follows an old note to himself about handing tasks to Claude from his phone while walking the dog, and goes looking for the entry in the Claude Desktop app that he used before.

His note refers to Dispatch, which is retired. To send work from a phone, he uses Claude Code on mobile. For sessions tied to his computer, the **Use Remote Control from your phone and other devices** dropdown in Desktop's **Settings > Code** or **Settings > Claude Code** sets whether new sessions connect to his other devices and whether Desktop offers his folders to them for new sessions. To save his Dispatch memory and chats, he follows the Dispatch help article at https://support.claude.com/en/articles/13947068.